**Sweep versus reader agents in the healthcare contracts skill**

The contracts skill in Anthropic's healthcare plugin reads contracts through two mechanisms. Its `verify` skill describes each one and how to check it.

| | Sweep | Reader agents |
|---|---|---|
| Form | the script `sweep.mjs`, with no agent loop | plain parallel Agent calls sent in one message |
| Job | one toolless extraction per document | only the rescue pass and no-CLI surfaces |
| Check | `--limit 2` on a scratch database, plus a `--groups` run | a query on worker time windows after a real run |

The rescue pass covers whatever the toolless extractions cannot finish. Reader agents run 10-wide (`getMaxToolUseConcurrency`).

To verify the sweep, run `sweep.mjs` with `--limit 2` against a scratch database selected through `CLAUDE_HEALTHCARE_DATA`. Also pass `--groups` with one two-document family JSON, and expect workers named `family:<label>` to appear in `shard_coverage`.

To confirm parallelism after a real run, compare each worker's first and last finding:

```
sql "SELECT worker, min(created_at), max(created_at) FROM findings WHERE run_id='<id>' GROUP BY worker"
```

The windows should overlap. Windows that chain end-to-start fail the check.

The CLI is the documents server's one-shot mode: `node servers/documents/src/index.mjs <tool> '<json-args>'` runs a single tool call without MCP, printing JSON on stdout, or exiting 1 with stderr output on error. Workers use the variant `<tool> -`, which takes JSON on stdin, to send document text without shell escaping. Running the file with no arguments starts MCP over stdio instead.